**Reading `verdict` and `no_verdict` in the diagnostic report**

A `verdict` line in the diagnostic report, with no `no_verdict` line present, confirms that the provider reviews Auto mode actions for the tested model in Claude Desktop on 3P with the Claude API. Both conditions must hold, and every model available to users needs its own run. Administrators get this result by following "Test Auto mode checks on one device" from the step **Start a Code session in Auto mode**, before Claude Code's built-in safety check ends on February 16, 2027.